# Decision guide: choosing a Claude Enterprise cost endpoint

Three analytics endpoints come up when a Claude Enterprise organization wants cost data. The right one depends on whether the integration is new and on what question it answers.

**Is this a new integration?** Use `GET /v1/organizations/analytics/cost`, part of the Usage and Cost Analytics API. The per-user endpoint described below is one of the legacy Claude Enterprise usage and cost reports, and new work should not start on it.

**Does an existing job need a ranking of users by spend?** That is the purpose of Get Per-User Cost, `GET /v1/organizations/analytics/user_cost_report`. It returns USD cost per user across a date range. It is available to organizations on a Claude Enterprise plan and requires an API key with the `read:analytics` scope. The ranking is adjustable:

| Parameter | Values | Default |
|---|---|---|
| `order_by` | `amount`, `list_amount` | `amount` |
| `order` | `desc`, `asc` | `desc` |
| `limit` | 1 to 1000 rows | 20 |

With the defaults, the first page shows the 20 highest-spending users. Setting `order=asc` puts the lowest spenders first. Further pages are fetched by sending the previous response's `next_page` value, an opaque cursor, as the `page` parameter.

**Does the question concern all cost, split by product?** The per-user report cannot answer it, because it omits any cost that has no user account. Code Review usage and Claude Tag (Claude in Slack) usage in Slack channels fall into that gap. Call this endpoint for the full breakdown:

```
GET /v1/organizations/analytics/cost_report?group_by[]=product
```